Looking for an Anthropic SDK method that refreshes a customer's OAuth tokens in Claude Platform Linked billing (beta) turns up nothing, since `auth.claude.com` lies outside every SDK. You write the POST yourself. In Python, the `httpx2` library that comes with the Anthropic SDK does the job:

```python
import os
from pathlib import Path

import httpx2


def refresh_tokens(refresh_token: str) -> dict:
    assertion_file = Path(os.environ["CLIENT_ASSERTION_FILE"])
    response = httpx2.post(
        "https://auth.claude.com/v1/oauth/token",
        json={
            "grant_type": "refresh_token",
            "refresh_token": refresh_token,
            "client_id": "clid_01ABcDeFgHiJkLmNoPqRsTuV",
            "client_assertion_type": "urn:ietf:params:oauth:client-assertion-type:jwt-bearer",
            "client_assertion": assertion_file.read_text().strip(),
        },
        timeout=10,
    )
    if not response.is_success:
        raise RuntimeError(f"Refresh failed: {response.status_code} {response.text}")
    return response.json()
```

Raising an error is all this function does on failure. Don't simply call it again: a retry can end the connection, and some failures call for pausing all customers' refreshes.